A dream, in Claude Managed Agents, takes two inputs: an existing memory store and past session transcripts. From them it produces an output memory store that is reorganized, with duplicates merged, stale entries replaced, and new insights surfaced. Dreams became available on May 6, 2026 as a research preview that developers had to request access to. Their endpoints were gated by a dedicated beta header, `dreaming-2026-04-21`.